The `/setup-zoom-oauth` skill, which belongs to the partner-built Zoom plugin for Claude, includes auth debugging in its scope and gives a warning about diagnosis. The last entry in its list of common mistakes reads "Treating auth failures as API failures without checking app configuration first". Under this guidance, the Zoom app's configuration is examined before a failure is attributed to the API.